# Worked example: a busy/idle indicator beside the Claude Code prompt

The goal is a Claude Code mod, written in JavaScript, that shows whether Claude is working and how many tool calls have happened, for instance `busy 3`. The right render site (a place where mods can draw) is `BesidePrompt`, which keeps a brief status visible at the terminal's bottom right.

Two conditions come first. Claude Code must be v2.1.331 or later, and a terminal session must use fullscreen rendering, enabled by running `/tui fullscreen` at the Claude Code prompt.

```javascript
let calls = 0

export function register(on) {
  on('tool.call', async ($, e, next) => {
    calls += 1
    $.ui.invalidate('ui.render')
    return next(e)
  })

  on('ui.render', { component: 'BesidePrompt' }, async ($, e, next) => {
    const { Text } = $.ui.resolve(e)
    const status = (e.props.isWorking ? 'busy ' : 'idle ') + calls
    if (status.length > e.props.maxColumns) return next(e)
    return Text({ children: [status] })
  })
}
```

The first hook counts each tool call, asks Claude Code for a redraw with `$.ui.invalidate('ui.render')`, and passes the event along.

The second hook receives only `BesidePrompt` events because of its matcher, the filter object given as the second argument to `on`. Writing `{ component: 'Pane' }` in that position would run the hook only for panes. The hook picks its word from `e.props.isWorking` and appends the count. A status has to fit in `e.props.maxColumns` columns, so a string that is too wide causes the hook to hand the event on without drawing.

That conditional `return next(e)` appears at sites that Claude Code already draws as well, where it leaves Claude Code's version untouched. A hook on `{ component: 'Spinner' }` can begin with `if (calls === 0) return next(e)`, and the spinner then looks as it does without the mod until a tool call has been counted.